**My subagent file is in `.claude/agents/`, I've waited a while, and it never shows up. Could something in the file itself be wrong?**

Quite possibly. Two problems inside the definition can keep a filesystem-based subagent from appearing in Claude Code: invalid frontmatter, and a duplicate `name`. Open the markdown file and check that the YAML in its frontmatter is valid. Then see whether an existing agent already uses that `name`.

Claude Code normally notices files in `~/.claude/agents/` and `.claude/agents/` within a few seconds. If the file checks out, consider other causes, such as a session started with `--disable-slash-commands`, or a same-named programmatic agent passed to the Agent SDK's `query()`, which overrides the file.